Analysts at an online marketplace only open alerts above a certain severity, and their manager worries about everything below the line. Anthropic's post "Preparing your security program for AI-accelerated offense" says a well-scoped triage agent, meaning a model that investigates alerts before a person does, can provide first-pass triage at 100% coverage. Where humans might look only at alerts above a given severity threshold, the agent can investigate every one and produce a structured disposition that a human can accept, reject or escalate. The post names three things that make this work. The model gets a minimal tool set (query, think, report), it chooses its own investigation strategy, and its output is measured against operational metrics. The manager's analysts would then review dispositions that cover the low-severity alerts as well.